Service accounts, federation issuers and federation rules are the three kinds of Workload Identity Federation (WIF) resource that the Claude Admin API can create and manage programmatically. Code can therefore handle all three without anyone clicking through the Claude Console, apart from a rule with the `org:admin` scope, which must be created in the Console. The endpoints for these resources use the path prefix `/v1/organizations`, which they share with the rest of the Admin API.